A request to fetch a Zoom meeting's details and "subscribe to events" is ambiguous, because that phrase means several different things in Zoom, and every meaning calls for its own mix of skills. The partner-built Zoom plugin for Claude, found in the anthropics/knowledge-work-plugins repository on GitHub, sorts out these meanings in a use-case guide under its `general` skill. That guide is titled "Retrieve Meeting Details and Subscribe to Events".